Marta writes backend code for an online furniture shop. Her manager has asked her to add a chat helper that answers customers' questions, and perhaps later a tool that automates order follow-ups. She wonders whether Anthropic's training is meant for working programmers like her.

"Building with the Claude API," a Claude Academy course, is aimed at exactly her role: software engineers who need to integrate Claude into production applications. The kinds of projects it names are chatbots, automation tools, and AI-powered features, and it covers the implementation patterns that such work needs. Her chat helper is a chatbot and her follow-up tool is an automation tool, so both match the course's intended audience.

The course is marked as retiring soon, so Marta should also look at the replacement its page points to.